To get a session thread's events as a list through the Claude API's beta endpoints for Amazon Bedrock, a client sends a GET request that identifies both the session and the thread. The session's identifier fills the `{session_id}` placeholder, the thread's identifier fills `{thread_id}`, and the path closes with `/events`:

```
GET /anthropic/v1/sessions/{session_id}/threads/{thread_id}/events
```

The beta reference for Amazon Bedrock calls this operation List Session Thread Events.